A newly hired in-house lawyer has been asked for a privacy assessment and worries that her draft will look nothing like the ones her department already files. Anthropic's privacy-legal plugin handles this through its pia-generation skill. During the plugin's first-run interview it reads a seed PIA, meaning one Privacy Impact Assessment the team is happy with. The skill tells Claude to write new PIAs using that seed structure from the config CLAUDE.md, so the result matches the team's other assessments. The skill's own default template is used only if no seed structure was captured. Claude is also told to prepend the work-product header from the `## Outputs` section of this file:

```
~/.claude/plugins/config/claude-for-legal/privacy-legal/CLAUDE.md
```

That header differs by user role, which is recorded under `## Who's using this`.